**I'm new to Claude plugins and was looking at PCB Checker for KiCad. What actually comes with it, and does any part of it connect to an outside address?**

The Claude marketplace listing for PCB Checker for KiCad shows two components under "What's included." The first is Pagespool for KiCad, which connects to `api.pagespool.com`, so one part does connect to a named address. The second is `kicad-checks`, which is meant to be used before checking a KiCad board or schematic, before someone orders a PCB (printed circuit board), or when someone asks about DRC or ERC findings, Gerber files, drill files or a parts list from a KiCad design.